Missed claims with no dependable discount to show for them: that was the outcome of one step down in the August 9, 2026 Claude Cookbook guide "Cost Optimization on the Claude API." Sonnet with prompt caching scored a perfect 10/10 at medium effort for $494 to $500 per 10,000 tasks. One level lower, the insurance-claims agent missed CLM-010 in a $484 trial and CLM-008 and CLM-009 in a $519 trial, scoring 9/10 and 8/10. That configuration was labeled `sonnet · low · cached`.